`chatway-real-time-events` is a skill that ships with the Claude marketplace plugin Shopify Customer Support by Chatway. It subscribes to Chatway MCP Events and handles the event callbacks that come in. The plugin's listing gives five examples of such callbacks: new conversations, visitor messages, assignments, resolutions and human handoff requests.